**Our translated novel keeps running past the output ceiling**

*We translate long books with Claude Opus 5.5 over the Messages API, and a single reply can't hold a whole one. Is 128K tokens a hard wall for this model?*

It's the wall for synchronous Messages API calls only. Send the same work through the Message Batches API and attach the beta header `output-300k-2026-03-24`, and Claude Opus 5.5 (`claude-opus-5-5`) can return up to 300k output tokens. Both pieces are needed: the higher ceiling belongs to batch requests, and it comes from that header. The 300k limit is a beta feature. A translation job that nobody watches in real time suits this route, and Batch API requests are also billed at 50% off input and output.